Filling in an ownership table for an ice rink's session-booking assistant, a developer reaches the row for the servers that her network's connector dials. The addresses are Cloudflare's, yet a colleague calls that hop "Anthropic-operated", and the table has one owner column.

The row needs two entries. In MCP tunnels on Claude Platform, a research preview (access on request) for reaching private MCP (Model Context Protocol) servers, that hop is the **tunnel edge**: the Cloudflare edge servers that the cloudflared connector dials out to. Cloudflare operates the underlying network and those servers. Anthropic provisions and controls the tunnel that runs over them, which is why the alias "the Anthropic-operated tunnel edge" exists alongside "the edge".

She writes "Cloudflare" for the network and "Anthropic" for the tunnel. Her own team runs cloudflared, the proxy and the booking MCP server inside the rink's network.